**Adding a file-reading tool halfway through a conversation**

*I need one so untrusted files arrive as tool results. Adding an entry to `tools` doesn't touch messages, so earlier thinking is safe, I assume?*

It isn't: on the Claude API, adding a regular tool to `tools` in a running conversation counts as an edit for preserved thinking, the check on replayed `thinking` blocks. Append the tool with `defer_loading: true` and announce it with a `tool_addition` block, under this beta:

```http
anthropic-beta: mid-conversation-tool-changes-2026-07-01
```

This route requires a non-deferred tool already in `tools`. If you have none, do three things in the same request: move the file's text out of the opening message or `system`, delete all earlier `thinking` and `redacted_thinking` blocks, and add a regular tool. Do that once, between tool rounds, and record it.